Forty minutes into processing a satellite image tile, the last thing a mapping company wants is to start over because the Claude API was overloaded for a while. Its Python agent uses async tools on the Messages API: the tile job was answered with `status: "running"` and continues in the company's own code.

Anthropic's sample loop sets `max_retries=10` on the client. Those retries usually last under a minute, and after the last failure the `finally` block stops the running work. The usual advice is not to wrap the Anthropic SDK in a retry loop of your own. An async tool loop is an exception when its work has to outlast the SDK's retries, because the extra retrying keeps that work alive. The developer catches overload and connection errors and sends the request again while calls are running. Attempts are separated by a delay, and their number has a limit.